An administrator of a third-party (3P) Claude Desktop deployment can have new tasks carry a banner that offers to import earlier history. To reach only computers where earlier sessions are found, the value is `detect`. To reach every user until they dismiss the banner or import, it is `show`. Left unset, the value is `off`. These values belong to `claudeAiImport.bannerBehavior`, which shipped with history import (`claudeAiImport.enabled`) in v1.28929.0 on 2026-08-11.